Tomás, a data engineer, hasn't updated Claude Code in a while. His company has started managing it from the Enterprise Admin Console, and he wants to know whether his installed copy is new enough to sign in to the organization.

The minimum version of the `claude` command depends on the organization's sign-in method:

* **2.1.336 or later** as the baseline
* **2.1.340 or later** if the organization uses in-app Google sign-in
* **2.1.345 or later** if it uses in-app Workforce Identity or Entra ID sign-in

In-app sign-in means that Claude Code itself signs the developer in to the cloud provider. Tomás's company uses in-app Entra ID sign-in, so he needs 2.1.345 or later. If his update stops at an earlier version, he switches to the latest release channel. He also works in VS Code, so he updates the VS Code extension too.